Prompts vanished from a florist's bouquet-suggestion traces on the day a developer pointed the Python client at a dedicated tracing pipeline. The deployment still has `ANTHROPIC_OPEN_TELEMETRY_TRACES_CONTENT_MODE=content`, so she suspects the hosting setup. The actual cause is her new line:

```python
client = Anthropic(open_telemetry={"tracer_provider": provider})
```

Passing `open_telemetry` to an Anthropic SDK client overrides that option's environment variables as a whole, nested keys included. A nested key left out of the code takes its default, even when its variable is set. Her content mode, which decides whether spans include prompts and responses, went back to `metadata_only`. Stating it in code restores the text:

```python
client = Anthropic(
    open_telemetry={"tracer_provider": provider, "traces": {"content_mode": "content"}}
)
```

The same rule applies to `openTelemetry` in TypeScript, Java and PHP, `OpenTelemetry` in C#, `option.With…()` in Go and `.open_telemetry()` in Rust.